**Required fields of the `"document"` object (Claude on Amazon Bedrock)**

The `"document"` object, which delivers a PDF to Claude on Amazon Bedrock, has three required fields: `"format"`, `"name"`, and `"source"`. The `"format"` field is set to `"pdf"`, `"name"` gives the filename without its extension, and `"source"` contains the file bytes. A complete Python example, where `file_bytes` is the PDF read as binary data:

```python
{"document": {"format": "pdf", "name": "earth", "source": {"bytes": file_bytes}}}
```